Event types in Anthropic's Go SDK, params in the PHP SDK, and types in the Rust and C# SDKs have something in common when they belong to Claude Managed Agents (beta): their names start the same way. The Java SDK, which provides builders and classes for Managed Agents, uses that naming too. The shared start of the name is `BetaManagedAgents`.